**`network.tlsTerminate.excludeDomains` in srt**

`network.tlsTerminate.excludeDomains` lists domain patterns, in the same syntax as `allowedDomains`, that Anthropic Sandbox Runtime (srt) does not TLS-terminate. Matching CONNECTs are tunnelled opaquely. The domain allowlist still applies, but `filterRequest` and credential injection do not apply to their HTTPS traffic. It is meant for mTLS upstreams, where only the in-sandbox client holds the client certificate, and for certificate-pinning clients that reject the MITM certificate.

```json
"tlsTerminate": {
  "excludeDomains": ["internal-mtls.example.net"],
  "extraCaCertPaths": ["/etc/internal-mtls-roots.pem"]
}
```